How does Claude decide that one of a developer's tools should be used at a given moment? In the Claude API it consults the explanatory text attached to each user-defined tool, so that text deserves detail. It lives in the `description` field. The tool's label matters as well: `get_weather`, `search_database` and `send_email` each state plainly what the tool does, which is the clarity to aim for in the `name` field.